**Q: My C++/CLI wrapper around the Zoom Video SDK gets video frames on a background thread. Which side is supposed to move them over to the UI thread, the wrapper or my C# app?**

Your C# app. The UI Integration Guide for Zoom Video SDK Windows, part of the partner-built Zoom plugin in Anthropic's knowledge-work-plugins GitHub repository, covers this as Pattern 7, thread marshaling. The native handler's `onVideoFrame` converts the YUV frame to a managed Bitmap while still on the native thread, then fires a managed event. The C# consumer must marshal that event to the UI thread itself.

```cpp
void NativeEventHandler::onVideoFrame(YUVData* frame) {
    ManagedWrapper^ wrapper = m_managed;
    if (wrapper) {
        Bitmap^ bitmap = wrapper->ConvertYUVToBitmap(frame);
        wrapper->FireVideoFrameEvent(bitmap);
    }
}
```

Here `m_managed` is the handler's reference to the managed wrapper object.